**Steered toward the wrong entry on a permitted list**

An application that validates URLs against its own list will reject any URL that is not on it, whatever a malicious email says. The email may still sway Claude to pick one listed URL over another, or to run an approved step at a different time. This is the limit of code checks for Claude API agents with async tools: injected tool output cannot bypass them but can affect choice and timing. Careful handling of untrusted output reduces the problem only partly.